`BetaManagedAgentsAgentMessageEventType.AgentMessage` was the enum member that v12 of the Claude API C# SDK compared a beta message event's `Type` against. In v13 (API version `2026-10-21`) the check uses the string:

```csharp
// v12
if (message.Type.Value() == BetaManagedAgentsAgentMessageEventType.AgentMessage) { }

// v13
if (message.Type.GetString() == "agent.message") { }
```

Code that distinguishes the variants of a union needs no rewrite, because `TryPick*`, `Switch`, and `Match` did not change.